After adding several new sections to the JSON schema for an insurance claim intake form, a developer sees requests to the Claude API fail with status 400 and this message:

```
Schema is too complex for compilation.
```

She starts hunting for a single bad keyword, but the message points elsewhere. With structured outputs, the feature that makes Claude's response follow a JSON schema, the API compiles the schemas and applies internal limits to the compiled size. This 400 error means the request went over those limits: the combined complexity of its schemas is more than can be compiled efficiently.

The fix is to reduce schema complexity. Optional parameters, union types, nested objects and the number of tools interact to enlarge the compiled result, so those are the parts of her request to examine and trim.